The evaluation step in the skill-creator skill's core loop is done with the user. After the skill under development has been run on test prompts, Claude is told to create benchmark.json and run `eval-viewer/generate_review.py` to help the user review the outputs. The same step also calls for running quantitative evals. Anthropic publishes skill-creator, a skill for creating and iteratively improving skills, in the claude-plugins-official GitHub repository.